**My apply failed with an API error. What do I send, and where?**

*Hi all, I hit an error from the Anthropic Terraform provider that I can't explain, and I think it may be a provider problem. I'd like to report it properly.*

Start with the error output. When the API returns an error, the Anthropic Terraform provider (in beta) reports four things: the error's message, its type, the endpoint, and the request ID. To report the problem, open an issue in the provider's GitHub repository, `anthropics/terraform-provider-anthropic`, at https://github.com/anthropics/terraform-provider-anthropic/issues. Copy the request ID from the error output and include it in the issue.